Dropping your own address from a Claude organization's IP allowlist is refused by the beta Admin API as long as the allowlist is on. The response reports the address that it saw in `current_ip`, so add a range covering it and resend. The code is 400 `ip_allowlist_would_lock_out`. Writing a list with zero ranges is refused under the same condition. The ways around that refusal are to leave one range in place or to switch the allowlist off in settings first, and the code to look for is 400 `ip_allowlist_cannot_remove_last_range`.